**Trying an MCP server in Claude before directory submission**

There is no staging copy of Claude for connector development, which means a developer with a running MCP (Model Context Protocol) server tests it in production. The step comes before the server is submitted to Claude's Connectors directory. To see how the real Claude client handles the server, the developer gives Claude the server's URL and adds it as a custom connector.